**We run Claude Code managed settings in `rbac_groups` mode. If an engineer belongs to three groups, whose settings apply? And what about someone in no group?**

The first match wins. In `rbac_groups` mode, a member receives the settings of the earliest RBAC Group in `rbac_group_order` that they belong to, and that list runs from highest precedence to lowest. If your engineer belongs to the groups in positions two, four and five, they get the settings of the group in position two. A member who belongs to none of the listed groups receives the default settings, and if no default is set, they receive no settings at all. Both the mode and the order come from `GET /v1/organizations/claude_code/managed_settings/configuration`, in the beta Claude Code Managed Settings API for Claude Enterprise organizations.